**Is there a worked example of a security policy written as a skill for Claude?**

Anthropic's AI-native SDLC playbook has one at `.claude/skills/secure-api-review/SKILL.md`. It triggers when creating or modifying an external-facing endpoint, reviewing API code, or generating an OpenAPI spec. Four rules follow. Every endpoint requires the gateway JWT, with no anonymous routes outside `/health`. Request bodies are validated against the OpenAPI schema, and unknown fields are rejected. Each state-changing endpoint emits an audit event with actor, action, entity and timestamp. Fields tagged `pii` in the schema never appear in logs or error messages. The last line has Claude run a check and report on it:

```
Run scripts/check-endpoints.sh and include its output in your summary.
```